**My guess is that Carta Healthcare picked Claude mostly on price. Was that the deciding factor?**

Price was not the deciding factor; security was. Anthropic's case study on Carta Healthcare names security as what decided the company's model selection. Carta handles sensitive medical information, including protected health information, and that requires rigorous data privacy controls. Claude's availability in Amazon Bedrock gave Carta the confidence it needed on two points: data privacy protections, and assurance that customer data would not be used for model training.